A workflow run's plan may use saved agents, and it may be allowed to define inline agents that are not saved. For agents read with the `anthropic_beta_agents` data source of the Anthropic Terraform provider, the usable saved agents, each resolved to a specific version, come back in an Attributes List called `predefined_agents`. Whether the plan can define inline agents comes back in `inline_agents`. Both are read-only and live in the `enabled` block of `workflows`:

```text
items.multiagent.multiagent_20261001.workflows.enabled.predefined_agents
items.multiagent.multiagent_20261001.workflows.enabled.inline_agents
```